**State Management best practices in advanced-workflows.md**

The "State Management" list in advanced-workflows.md, from the command-development skill of the plugin-dev plugin, sets out five practices for Claude Code slash-command workflows that carry information between invocations:

1. **Persistent state**: use `.local.md` files.
2. **Atomic updates**: write complete state files atomically.
3. **State validation**: check the state file's format and completeness.
4. **Cleanup**: remove stale state files.
5. **Documentation**: document the state file formats.